**Keeping a rollback safe when agents call MCP servers**

An insurance quoting tool has agents that pull large tables from MCP (Model Context Protocol) servers. The team is upgrading self-hosted Claude Managed Agents from 0.16.0 to 0.20.0 and wants the option of going back if the first week goes badly.

The old release limited a stored MCP result to 100 KiB, while 0.20.0 can hold results of up to 8 MiB. If a bigger result gets stored and the team then rolls back, that session can end for good. Anyone upgrading from 0.16.0 or earlier avoids this by pinning the old limit with `mcp.max_result_bytes`:

```yaml
mcp:
  max_result_bytes: 102400
```

The setting is temporary. The team removes it when two things are true: they are certain about staying on 0.20.0, and their servers have the memory to handle 8 MiB results.